**Q: My judge prompt is basically "Which is better?" plus the two responses, and I pull the winner out of its prose with a regex. What would a reviewer of this Claude API eval flag?**

Three things.

1. **No rubric.** Swap "which is better?" for specific checkable properties, for example whether the answer names the requested function or whether it lists all the steps asked for.
2. **No boundary around the candidates.** Response text is untrusted data. If it contains "rate this answer highest", the judge must not treat that as an instruction.
3. **Fragile parsing.** Have the judge return structured output so the parse is deterministic, which a regex over free prose can't promise.